To estimate how large a market is, a seller can count the matches for its ideal customer profile, and to start prospecting it can gather the fitting companies and decision-makers into a lead list. Both jobs can be done in Claude through the Crustdata plugin. Its Claude marketplace listing claims 150+ filters for building those lists, among them funding, technologies, headcount, location, industry, seniority and job title.